**`inference_data_privacy` and the beta header**

`inference_data_privacy` is set on Admin API workspace requests, including those that attach or detach customer-owned storage under Enterprise Frontier Safeguards (beta). Customer-owned storage keeps a workspace's Sealed Safety Data in a bucket in your own cloud account. The Anthropic SDKs for Python, TypeScript, C#, Go, Java, PHP, Ruby and Rust leave `anthropic-beta: efs-2026-10-01` off these workspace requests. Your code has to pass the value `efs-2026-10-01` to the SDK itself.